# Design note: Claude Tag in guest and shared Slack channels

Who belongs to a Slack channel, and which workspaces share it, decides whether Claude Tag (Claude in Slack) answers there. One term matters throughout. A Claude organization is the account a company sets up for Claude, and every workspace where Claude runs is connected to one.

**Channels with guests.** The default is off. A mention in a channel that includes guest accounts gets no reply until an Owner or a Claude Tag admin turns Claude on, which they can do for a channel, a workspace, or all of Slack.

**Slack Connect channels.** These are shared with another company, and the default is again off. Someone who mentions Claude there sees no reply and no notice. An Owner or a Claude Tag admin can enable Claude for a channel, a workspace, or all of Slack through **How should Claude work in channels with guests**.

**Shared channels spanning different Claude organizations.** Claude won't reply and posts a refusal message instead. Because Slack doesn't show how a workspace is connected, that message is the signal. Point people to a DM with Claude or to a channel that belongs to one workspace.

**Shared channels within one Claude organization.** Claude replies here, provided an admin hasn't turned it off for these channels, but it works with only the organization's default access and settings. Repositories, instructions, and memory set up for the channel or its workspaces don't apply, and Claude posts a notice in the thread explaining this from time to time. Where guest access is restricted, the guest check applies first.

**Planning consequence.** Work that depends on a channel's own repositories, instructions, or memory won't get them in a channel shared across workspaces.